**Which optional `SessionStore` methods do you need?**

A `SessionStore` is the Claude Agent SDK adapter that mirrors session transcripts to your backend. Every store implements `append` and `load`. The remaining four methods are optional, and each one enables a specific behavior. The names below are TypeScript; in Python they are `list_sessions`, `list_session_summaries`, `delete`, and `list_subkeys`, and an unneeded one can be left out or raise `NotImplementedError`.

**You use `continue: true`.** Implement `listSessions(projectKey)`, which returns `{ sessionId, mtime }` entries. `query()` and `startup()` call it when `continue: true` is set, and they throw if it is undefined.

**You call `listSessions({ sessionStore })`.** Implement at least one listing method. The helper throws when the store has neither `listSessions` nor `listSessionSummaries`.

**You want listing done in one call.** Implement `listSessionSummaries(projectKey)`, which returns metadata for all sessions at once. The cost is that you maintain those summaries inside `append`. Without it, the SDK falls back to the store's `listSessions` and then runs `load` for each session.

**You call `deleteSession({ sessionStore })`.** Implement `delete`. When it receives the main key, meaning a key with no `subpath`, it has to remove every subkey of that session and the session's summary entry as well, so the session disappears from `listSessionSummaries`. If your backend is append-only, leave `delete` undefined, and deletion becomes a no-op.

**Your agents spawn subagents.** Implement `listSubkeys`. The SDK calls it during resume to find subagent transcripts, and when it is missing only the main transcript comes back.

The types needed to write any of these, `SessionStore`, `SessionKey`, `SessionStoreEntry`, and `SessionSummaryEntry`, are exported from `@anthropic-ai/claude-agent-sdk` for TypeScript and from `claude_agent_sdk` for Python.